**Q: Our shared HTTP client stamps `anthropic-workspace-id` on every call. Will that scope my Claude Tag API requests to that workspace?**

It won't have any effect. The Claude Tag API (beta, Claude Enterprise organizations only) ignores the `anthropic-workspace-id` header, because nothing in Claude Tag belongs to a Claude Platform workspace.

Claude Tag is a claude.ai product. It is unrelated to the Claude Console and to Claude Platform organizations, workspaces and API usage. That means you can't use the header to split Claude Tag resources along your Claude Platform workspace lines. Each request acts on the Claude Enterprise organization that the key belongs to, whatever value the header holds.